**Q: What problem is the employment-legal plugin's investigation skill built to solve? I've run workplace investigations for years and I'm curious what it thinks goes wrong.**

The internal-investigation skill, part of the employment-legal plugin in Anthropic's claude-for-legal repository, says that internal investigations fail in two ways. Coverage gaps are sources that were never gathered. Synthesis gaps are evidence that was gathered but never connected.

The skill is designed to handle both. It tracks what has and hasn't been gathered, it processes document dumps to surface what matters without burying the attorney, and it maintains a structured log. That log can be turned into a privileged memo at any point in the investigation. The skill adds a caveat about that label: marking a document does not itself create privilege.